To see effort in Claude Code's OpenTelemetry traces, look at the `claude_code.llm_request` span: since version 2.1.274 it carries an `effort` attribute that matches the `api_request` event. That release also gave telemetry readers a record of where managed settings came from and what state the policy helper is in, with redacted settings and digests added under `OTEL_LOG_MANAGED_SETTINGS=1`. The event that carries this record is named `claude_code.managed_settings_resolved`.